Lambdas are rare in the codebase of a hotel housekeeping scheduler, whose team prefers plain `if` statements. A developer handling Claude's replies wants to test whether a piece of the reply is reasoning and then pull it out in that same style.

The Claude API Java SDK supports this. Each item in a reply's `content()` is a `ContentBlock`, and besides the `Optional`-returning accessors `.thinking()` and `.text()`, it has pairs made of a boolean check and an unwrap, such as `isThinking()` and `asThinking()`:

```java
for (ContentBlock block : client.messages().create(params).content()) {
    if (block.isThinking()) {
        System.out.println("[thinking] " + block.asThinking().thinking());
    }
}
```

The check matters. An unwrap call throws when the block is a different variant, so calling `asThinking()` on a text block raises an exception. Code that would rather not guard each call can use `block.thinking().ifPresent(...)`, which runs only for thinking blocks.